Authentication and meeting control in the Zoom Windows Meeting SDK are handled by two top-level singleton services, both made by global functions. JWT and user login belong to `IAuthService`, which an app creates by calling `CreateAuthService(&authService)` on an `IAuthService*` variable. Joining a meeting, leaving it and reaching meeting features belong to `IMeetingService`, created by `CreateMeetingService(&meetingService)` on an `IMeetingService*` variable. The Zoom plugin in Anthropic's knowledge-work-plugins repository documents both calls in its Windows architecture guide.